**Q: How should I write out a progress checklist in an Agent Skill? An example would help.**

Markdown checkboxes under a "Progress:" line work, with each step naming the script to run or the file to edit. This example covers a form processing workflow:

```markdown
## Form processing workflow

Progress:
- [ ] Step 1: Analyze the form (run `scripts/analyze_form.py`)
- [ ] Step 2: Create field mapping (edit `fields.json`)
- [ ] Step 3: Validate mapping (run `scripts/validate_fields.py`)
- [ ] Step 4: Fill the form (run `scripts/fill_form.py`)
- [ ] Step 5: Verify output (run `scripts/verify_output.py`)
```

Four of the five steps point to a script in the skill's `scripts/` directory, while step 2 points to `fields.json`, the file the agent edits. The mapping is validated before the form gets filled, and the output is verified at the end. A checklist like this helps the agent track progress and avoid skipping steps.